Claude Whiteboards is in beta, and one of its limitations at launch concerns connected apps. On a whiteboard, which is a shared board for thinking through ideas, Claude works from what's on the board. It doesn't use context from the apps you have connected. Details you want Claude to consider therefore need to be on the board.